Before coding agents in CodeRabbit's system receive their work, issues are broken down into structured plans and those plans go through validation. The handoff to the coding agents follows that check. This ordering serves the aim of settling hard decisions upstream, ahead of execution. The component responsible for both the decomposition and the validation is CodeRabbit's planning agent, one part of the orchestration layer that CodeRabbit built on Claude.